Some services accept an API key as the username of HTTP Basic authentication. To store such a key in a Claude Tag Bundle, put it in `username` and still supply `password`, which is required but may be an empty string. Both fields are treated as secrets. The credential type for this in the beta Claude Tag API (Claude Enterprise organizations only) is `basic`.